# MCP Server Sign-In and OAuth Errors in Claude Code

Claude Code connects to outside tools through MCP (Model Context Protocol) servers, and a server can hold its own sign-in. Failures of that sign-in count as authentication errors, and several name the affected server where `<name>` appears below.

Two messages carry their remedy. `MCP server "<name>" needs you to sign in again (run /mcp to re-authenticate)` asks for a fresh sign-in. `MCP server "<name>" needs additional permissions (scope: "<scope>") — run /mcp to re-authenticate` reports a missing scope, which is a named permission. In both cases the command is `/mcp`.

A second group describes trouble with a credential that already exists:

- `MCP server "<name>" requires re-authorization (token expired)`
- `Couldn't read the stored credentials for MCP server "<name>", so the request didn't run`
- `A request to MCP server "<name>" was sent without your stored credentials`

The last two differ in outcome. In one the request never ran, and in the other it went out lacking the credentials.

Problems in the sign-in exchange itself are also authentication errors. These include `This server's URL is missing or not a valid URL, so sign-in can't start`, `Issuer mismatch in authorization response (RFC 9207)`, `Stopped an OAuth request` and `Refusing to send credentials to non-https token endpoint`.

One pair has a separate remedy. When Claude Code prints `This service doesn't accept sign-ins from Claude Code` or `Incompatible auth server: does not support dynamic client registration`, the way forward is to use pre-configured OAuth credentials.